**Expensing prepaid insurance, software and rent**

Insurance, software, rent and similar costs paid in advance are moved to expense period by period. Anthropic's finance plugin does this by crediting the prepaid expense accounts and debiting the expense account that matches each type of cost. Every item's amount for the period is calculated from the prepaid amortization schedule. The plugin's `journal-entry` skill handles this under the type `prepaid`.